# Worked Example: One Prompt, Three Claude Models in Python

Suppose an app needs a two-sentence definition of a term, and you want to know which Claude model should produce it. This Python loop sends one prompt to Claude Haiku 4.5 (`claude-haiku-4-5`), Claude Sonnet 5 (`claude-sonnet-5`) and Claude Opus 5 (`claude-opus-5`). In the code, `client` is a Claude API client and `prompt` holds the request for the definition.

```python
models = ["claude-haiku-4-5", "claude-sonnet-5", "claude-opus-5"]

for model in models:
    response = client.messages.create(
        model=model,
        max_tokens=300,
        messages=[{"role": "user", "content": prompt}],
    )
    print(model, response.usage)
```

**What stays fixed.** All three requests share the same prompt and the same `max_tokens` of 300. The `model` field is the only thing that changes.

**What gets printed.** Each line shows a model ID followed by `response.usage`, which holds the input and output token counts returned by the API. Your bill is calculated on those counts.

**How the models differ on this task.** Claude Opus 5 takes the longest and its answer reads the most polished, but a two-sentence definition has no use for that polish. Claude Sonnet 5 tightens the writing a little. Claude Haiku 4.5 returns a very competent two-sentence answer, often in under a second.

**The decision.** Choose the cheapest model whose output you would be willing to ship. For this definition, that is Claude Haiku 4.5. A harder job, such as a regulatory response, would go through the same comparison and probably land on Claude Opus 5.